Marta, a finance operations lead, has a job in the Claude tab of Claude Desktop that reconciles spreadsheets every night, and she often chats with Claude about uploaded files during the day. She keeps everything in **Manual** mode and wants to know which of these activities the model provider checks.

Her company connects through an LLM gateway and runs Claude Desktop 19.28495.1 or later, so both are checked. On those versions, Claude tab sessions in **Manual** mode ask the model provider behind the gateway for its safety review, and that group includes two cases that are easy to overlook. One is a scheduled task's runs, such as her nightly job. The other is a chat where advanced file analysis is on. Both ask for the review even where `autoModeEnabled` is `false`. Code sessions in **Manual** mode don't ask for a review of shell commands.